**So I've got a pile of Word files and a few PDFs from my team. Can the Accessfy plugin for Claude check all of them and fix whatever's wrong in both kinds?**

Checking works for both kinds, but the repair is described for only one. The Accessfy Accessibility Checker – WCAG 2.2 plugin has a `/doc` command that uses Accessfy to check a Word (.docx) or PDF document for accessibility problems. According to the plugin's marketplace listing, the command also repairs Word files. The listing names only Word files for repair under `/doc`, so expect the command to check your PDFs and to both check and repair your .docx files.